A security engineer named Tomás has a long codebase audit running in Claude Code and needs his terminal back. He picks `Move to background and exit`. An hour later he checks in and sees no progress.

The audit is a dynamic workflow: a script Claude wrote to orchestrate many subagents. When you background a session or choose `Move to background and exit` during a run, check the background session afterward. If the run hasn't continued, ask Claude in that background session to relaunch the workflow.

Depending on the session's permission mode, Claude Code asks for approval before the relaunch goes ahead. If agent view lists the session under `Needs input`, Tomás attaches to it and answers the approval prompt there.